`/discord:configure`, run with no arguments, is the status mode of the Discord plugin's `configure` skill for Claude Code. The skill tells Claude to read both state files, `.env` and `access.json`, and report on them. Claude says whether the bot token is set and, if it is, shows the first 6 characters masked. It then gives the DM policy with a one-line meaning, the count of allowed senders with their display names or snowflakes (Discord IDs), the count of pending pairings with any codes and display names, and the number of guild channels opted in.

```
/discord:configure
```